Hannah archives the output of failed compiler runs and notices two oddities. The middle of a long error listing is missing, and one entry has a sentence about a timeout that her compiler never prints.

Both come from Claude Code. Her archive is fed by a `PostToolUseFailure` hook, a handler that runs when a tool fails during execution and receives the failure text in its `error` field. Claude Code shortens long strings by cutting from the middle and leaving a marker of the form `... [N characters truncated] ...` in the gap. It can also add lines of its own, such as `Command timed out after 2m 0s`.

Hannah should not treat `error` as a complete or verbatim copy of the command's output. It works as display text, while her script's decisions can rely on `tool_name`, `is_interrupt` and the `Exit code N` first line.